**Q: My MCP client speaks only revision `2026-07-28`. I figured older servers would just return a tidy version error. True?**

That assumption doesn't hold. A modern-only Model Context Protocol client, one that sends version and capabilities as per-request `_meta`, fails against a legacy server, meaning revision `2025-11-25` or earlier, which establishes a session through the `initialize` handshake. The way it fails varies. A legacy server may reject the request with an implementation-defined error, it may stay silent, or it may even process a method whose era is ambiguous under legacy semantics. To actually work with such servers, the client has to be dual-era, supporting both modern and legacy versions so that it can fall back to `initialize`.